**Getting a session summary on demand in Claude Code**

*Question:* I like the little summary Claude Code shows when I come back from a break. I figured the only way to see one is to walk away for a while. Right?

*Answer:* You don't need to leave. What you have been seeing is the automatic session recap, which appears after you've been away. To get a summary whenever you want one, run:

```
/recap
```

The `/recap` command generates a one-line summary of the current session on demand. Don't confuse it with `/compact`, which summarizes a long conversation in order to free space in the context window.